`organization_installation_preference_inherited` shows whether an organization-owned plugin in the Claude Enterprise Plugins API follows its marketplace's default installation setting. It becomes `false` once you set the `organization` target, even if the value you send equals the default. From then on, later changes to the marketplace default no longer reach the plugin. Removing the organization-wide setting with `DELETE /v1/organizations/plugins/{plugin_id}/installation_settings/organization` restores inheritance, turns the field back to `true`, and leaves group settings as they were.